Family historians who use a genealogy chat report that some answers late in a session take longer to begin than they did last month, yet no exception appears anywhere. The app recently adopted a Claude API message thread, which lets every call after a conversation's first send only its new messages.

A thread can fail silently. When a continue (a follow-up call on the thread) can't go on, the entire conversation is uploaded again, and that is slower than using no thread at all. An SDK helper may do the resend, or drop the thread, without raising an error that the application sees.

The evidence is in the size of each request. The developer records request bytes, counts the large requests that occur after each conversation's first call, and reports that count beside every timing.